**For a helpdesk-style agent on Claude Managed Agents, would checker agents or a client loop that re-verifies each reply be a good substitute for outcomes?**

No, neither is the recommended design, and an outcome per answer isn't either. In the Managed Agents beta, an agent that holds a conversation or handles a stream of questions or requests (Q&A, support, a solver) is driven with plain `user.message` events. That holds however much accuracy matters to you: no outcome for each answer, no checker agents and no client-side re-check loop.

Outcomes, started by `user.define_outcome` and graded against a rubric, are meant for sessions whose job is one deliverable. A helpdesk reply is not one. A request that becomes its own deliverable, such as a PR per issue, does get an outcome.